# How to stream a Claude Opus 5.5 request with effort, adaptive thinking and fast mode (Python SDK)

These steps follow the Claude Cookbook's latency optimization notebook, which requires the Python `anthropic` package at 2.2.0 or later.

**1. Choose an effort level.** The Claude API takes effort per request inside `output_config`. The notebook compares `"low"`, `"medium"` and `"high"`. Claude Opus 5.5 defaults to medium, which the notebook keeps as its baseline.

**2. Configure thinking.** For adaptive thinking, the notebook sends `{"type": "adaptive", "display": "omitted"}`. It attaches the `display` field to the adaptive type and to no other thinking type.

**3. Turn on fast mode if you want it.** Fast mode speeds up output and needs two settings together: `speed` set to `"fast"` and the beta `fast-mode-2026-02-01`. Of Opus 5.5, Sonnet 5.5 and Haiku 5.5, only Opus 5.5 supports it.

**4. Pick the matching client namespace.** A request that carries `betas` belongs on `client.beta.messages`, and any other request belongs on `client.messages`. Checking for the key lets one function serve both cases.

```python
import anthropic

client = anthropic.Anthropic(max_retries=0)

def stream_opus(fast=False, **request):
    request |= {
        "model": "claude-opus-5-5",
        "thinking": {"type": "adaptive", "display": "omitted"},
        "output_config": {"effort": "medium"},
    }
    if fast:
        request |= {"speed": "fast", "betas": ["fast-mode-2026-02-01"]}
    api = client.beta.messages if "betas" in request else client.messages
    with api.stream(**request) as stream:
        return stream.get_final_message()
```

The caller supplies the remaining request fields through `**request`. With `fast=True`, the added `betas` key sends the stream through the beta namespace. With `fast=False`, the same Opus 5.5 request runs at standard speed through `client.messages`. To test another effort level, change the string in `output_config` and leave the other settings as they are.